Before budgeting two sprints to rebuild how a fitness-coaching app trims long chats, its engineering manager wants evidence that the rebuild matters. The app runs on Claude Sonnet 5.5 and summarizes older turns client-side, which breaks preserved thinking, the Claude API check that each `thinking` block still matches the history before it.

A rewrite is not automatically required. The team can run its existing harness through its eval with `drop_block` set in the eval runner's configuration, never in production code. It records `input_transformations` for each response and joins them to each conversation's score and token usage, which shows whether conversations that lost reasoning scored worse or used more tokens. That result is the cost of the current scheme, and the decision gets recorded. If the team tries the append-only on-demand compaction in the `compact-2026-09-04` beta, it measures that the same way, using the `drop_block` run as the before number.